A sales analytics assistant uses code execution, an MCP server and some in-house functions. Its follow-up builder copies only `messages` and `tools` from one request to the next, and the developer wants to know whether that is enough.

It falls short in two cases. In the Claude Messages API, a mixed `tool_use` response contains a client tool call (run by your code) alongside a server tool call that is still waiting for its result. The usual follow-up echoes the content, adds only `tool_result` blocks and repeats `tools`. One more field is needed when:

- The response includes a `container`. Send its ID back, following the code execution tool's container reuse mechanism.
- The waiting block is an `mcp_tool_use` block. Send the same `mcp_servers` as before.

The builder should check the response for a `container` and carry `mcp_servers` forward when an MCP call is waiting.